**Effort and model tier as adjustment steps**

Effort is a level chosen for each request on Claude Platform, and it is one of the levers that exchange cost for intelligence. Lowering it on the model already in use is the thing to try when quality is fine but costs are too high. When quality falls short, the first step is restoring effort if it was lowered. If it was not, move to the next model tier up at that model's default effort, for example from Claude Sonnet 5.5 to Claude Opus 5.5.